**Q: I learned that system prompt, effort and tools are all fixed at the top of a Claude API request. Is changing them mid-chat still only possible up there?**

No. The Claude API has in-message forms of these changes:

- **Instructions:** send a mid-conversation system message instead of editing the system prompt. It keeps the prompt cache.
- **Effort:** use per-message effort (beta) instead of changing top-level `effort`. It also keeps the cache.
- **Tools:** the add, remove, or turn off tools feature (beta) adds a tool in a message.

Check which models support mid-conversation system messages and per-message effort before you depend on them. On models that run the prefix check, editing the system prompt or `tools` can return a 400 error, so send those changes in `messages` where your platform supports it.